**Can Claude actually click around a website, or does it only look at screenshots?**

It does both. The browser use tool on Claude Platform lets Claude navigate, read, and interact with webpages inside a browser that your own application runs. Claude has two ways of working with a page. One is structural: it reads the accessibility tree, individual elements, forms, and tabs. The other is visual: it takes screenshots and acts on viewport coordinates. Because of the structural route, Claude can often target a link or a text box by a reference from the page's structure instead of estimating its position in an image. You supply and operate the browser, and Claude tells your application which actions to perform in it.